**Building a custom GitHub workflow on Claude Code**

A team that wants to design its own GitHub Actions workflow around Claude Code needs a step that runs Claude Code from inside that workflow. Anthropic provides a GitHub Action for this, described in `base-action/README.md` within the anthropics/claude-code-action repository. With it, any custom workflow can be constructed on top of Claude Code. That action is the Claude Code Base Action, `anthropics/claude-code-base-action`.